The Claude Code routine fire endpoint is the HTTP entry point for routines, the saved configurations (prompt, repositories, connectors) in Claude Code on the web.

```http
POST https://api.anthropic.com/v1/claude_code/routines/{routine_id}/fire
```

Sending a POST to it starts a new run of a routine that already exists, on demand, and the reply carries the ID and URL of the resulting session. The API is experimental: its request and response shapes, its rate limits, and its token semantics might change.